**Troubleshooting Claude Tag tools in a channel**

These entries cover two kinds of tools. Connections are team tools linked to a channel, and personal connectors are tools you set up in your own Claude account, usable in channels where that is available to your organization.

**Claude finds a ticket but will not update it.** In a team connection, Claude is limited to what its own account in that tool allows. If the account is read-only in the issue tracker, Claude can look tickets up and cannot change them, no matter who asks. Your admin sets up that account. When it has permission to make changes, anyone in the channel can ask Claude to update a ticket.

**A change I requested shows Claude's account instead of my name.** This is expected for team connections. Everything Claude does there is recorded under Claude's account, not under the requester.

**I don't know whether a tool is reachable here.** Post `@Claude what can you access from this channel?` and Claude lists the tools and data sources it can use. For a missing tool, go to whoever manages Claude Tag for the channel.

**The personal connector prompt offers only one way to allow.** Claude's prompt normally includes both Allow and Allow with review, alongside Don't allow. On the Enterprise plan, an Owner of your Claude organization can remove one of those two Allow choices, which would leave you with a single one.

**Claude is using my connectors and I want it to quit.** Find Claude's message saying that it is going to use your connectors, and select Stop beneath it.